Decisions, follow-ups, a meeting row and sources can all be drawn out of a transcript or a set of notes with one command in the Unpaid Intern plugin. The Claude marketplace listing describes it as "Turn a transcript or notes into decisions, follow-ups, a meeting row, and sources," and the command is called `/debrief`.